**Q: When did `ant` get `billing_policy`? Also, any webhook events for external key failures?**

Both arrived in Anthropic CLI (`ant`) 2.11.0, released on 2026-11-17. That version added beta support for the `billing_policy` request parameter, and it added webhook events for external key failure and recovery, so there were events for the key recovering as well as for it failing.

Webhook coverage had been extended about a month earlier too. Version 1.44.0, released on 2026-10-20, added org webhook endpoints and user profile enforcement events. The beta label in 2.11.0 was attached to the `billing_policy` support.